No Foundry-named dependency appears in the install step for three of the languages that can call Claude in Microsoft Foundry. PHP needs the most typing, since Guzzle 7 is installed next to the SDK with `composer require "anthropic-ai/sdk" "guzzlehttp/guzzle:^7"`. Ruby takes `bundle add anthropic`, and Python takes `pip install -U "anthropic"`. In each of these languages, the package being installed is the general Anthropic SDK.